**Protecting user trust through uniform moderation**

User trust can erode when moderation decisions are inconsistent or biased. A platform with complex guidelines therefore needs a moderator that reads those guidelines correctly and applies them the same way to every post. Advanced reasoning makes that kind of even-handed application possible, and it is why Claude suits content moderation where consistency matters: the model interprets intricate rules uniformly, reducing the chance of uneven or unfair outcomes.